**Q: I believe hookify keeps its rules in the project's `.claude` folder, with names ending in `.local.md`. Have I got that correct?**

You have. In the hookify plugin from Anthropic's claude-plugins-official repository, rule files live in the project's `.claude` directory and follow the naming pattern `.claude/hookify.*.local.md`. One example is `.claude/hookify.dangerous-rm.local.md`, which appears in the sample output of the `/hookify:list` command.

That command, which shows all rules configured in the project, locates them by having Claude run the Glob tool with this pattern:

```
pattern: ".claude/hookify.*.local.md"
```

A matching name therefore starts with `hookify.` and ends with `.local.md`, and the part in between varies from file to file.